**Lesson: what has to be true before a Claude Tag delete call goes through**

The Python SDK removes a Slack channel from Claude Tag with one irreversible call:

```python
import anthropic

client = anthropic.Anthropic()

deleted = client.beta.organization.claude_tag.slack_channels.delete(
    "slch_011CZkZmRt4vNq8sHbYw2KdX"
)

print(deleted.slack_channel_id)
```

The last line prints the ID of the channel that was removed. Three conditions surround the call.

**Eligibility.** The Claude Tag API is in beta, under the header `experimental-claude-tag-2026-10-21`, and is open to Claude Enterprise organizations alone.

**Credentials.** The code passes no key to the client. The sample relies on the `ANTHROPIC_API_KEY` environment variable, which must hold the Enterprise Admin API key from the Claude Tag API prerequisites.

**Channel state.** As a protection for channels in use, the API usually turns down a removal while Claude is on in the channel. Preparation therefore starts by finding the `slch_` ID and setting the channel's `enabled` field to `false`; the C# and Go SDKs spell it `Enabled`. The exception is a restricted compliance configuration, zero data retention being one example. There the setting cannot be changed, the administrator needs only the ID, and the removal succeeds even though Claude is on.

When the call fails, the status code decides where to look. A `400` calls for the channel removal rules, found among the Claude Tag channel and workspace rules. Anything else is a matter for Claude Tag API troubleshooting.